A StockPilot workshop submission reports the attendee's final eval score as a percentage. The number comes from the `score` field of the newest `starter.json` report under `evals/reports/`. In the command below, `ls -t` and `head -1` pick that newest report, and a short Python program loads the JSON and prints the score.

```bash
ls -t evals/reports/*/starter.json | head -1 | xargs cat | python -c "import json,sys; d=json.load(sys.stdin); print(f'{d[\"score\"]:.0%}')"
```

Claude runs it during the second step of the `submit-solution` skill in anthropics/cwc-workshops.